Orchestrator-workers, a pattern in which a central orchestrator LLM assigns subtasks to worker LLMs, is credited with adaptability and flexibility in the Claude Cookbook recipe of December 19, 2024. Adaptability means that the orchestrator determines the best approach for each unique input instead of repeating a fixed plan. Flexibility means that the pattern is easy to apply to a different domain by changing the prompts. The recipe demonstrates both with a Python system that writes marketing copy.